**Q: We haven't hooked up our ERP yet. I assume Anthropic's Finance & Accounting plugin won't do anything until we do?**

It is still usable. Without ERP (enterprise resource planning) and data warehouse connections, you can paste data or upload files for analysis.

The plugin's README, in anthropics/knowledge-work-plugins, does say that it works best when connected to your financial data sources through MCP (Model Context Protocol) servers. Connecting ERP and data warehouse servers is what lets it pull financial data automatically.

When you are ready to set that up, add your data source MCP servers to the `mcpServers` section of the `.mcp.json` file in the plugin directory.